**Tired of asking the same question every few minutes**

Mei is a backend developer waiting on a slow test run. She has Claude Code open in her terminal, and she keeps retyping a request to check whether the run has finished. She needs the repeated check only for this afternoon, while she is working in that session.

The `/loop` command in Claude Code is made for this. It runs in the current CLI session and is best for quick polling while a session is open.

```text
/loop
```

Where it runs also marks its limit. Because `/loop` belongs to the open session, it is not the choice for an overnight job with the computer off, which suits a cloud scheduled task. Work tied to repository events like opened PRs suits GitHub Actions.